An agent that feels slow or costly cannot be fixed by removing its reasoning, because Managed Agents on Claude Platform runs with thinking permanently enabled. The available adjustment is to lower effort on the model that the agent uses. Answers with no up-front reasoning belong to a different product: a Messages API request whose `thinking.type` carries the value that its model accepts, for example `"between_tools"` on Claude Sonnet 5.5.